The GrowSurf plugin in the Claude marketplace, which manages GrowSurf referral and affiliate programs, lists five tools for reading campaign data. Each name starts with `growsurf_get_campaign`:

```
growsurf_get_campaign
growsurf_get_campaign_analytics
growsurf_get_campaign_activation_analytics
growsurf_get_campaign_design
growsurf_get_campaign_emails
```

The names point to the campaign itself, its analytics, its activation analytics, its design and its emails.